**Which Compliance API activities should I alert on for Claude Enterprise MCP tunnel changes?**

With the Compliance API turned on, set alerts on five activities:

| Activity | What changed |
| --- | --- |
| `tunnel_certificate_added` | A certificate authority (CA) was added |
| `tunnel_certificate_revoked` | A CA was revoked |
| `tunnel_token_minted` | A token was created |
| `tunnel_token_revoked` | A token was revoked |
| `tunnel_archived` | A tunnel was archived |

The two token activities cover both kinds of tunnel token, the connect token and the setup token. Since Anthropic sends no email about a CA change, `tunnel_certificate_added` is the alert that flags a new CA. Back these alerts with a scheduled check of the tunnel's CAs.